"Bug scoping" is a scheduled task suggested for Claude in the Claude marketplace listing for the Fullstory connector. It has three steps. Claude opens the session behind a new ticket, diffs the screen at the moment it broke, and counts who else hit the bug. The listing offers it as one of three standing jobs, alongside silent-failure watch and opportunity engine.